**The cursor and `truncated` in MCP Events**

The cursor in the Model Context Protocol (MCP) Events extension is an opaque value defined by the server, and it lets a client resume after a disconnect. SEP-3415 (created 2026-10-05, for protocol revision `2026-07-28` and later) makes replay optional per event type, so a client cannot assume that every type replays missed events. The flag `truncated: true` signals that events were skipped.